HTTP 200 is the success status of `POST /v1/organizations/users/{user_id}/sign_out`, the beta Admin API endpoint with which a Claude Enterprise organization signs a member out of Claude on every browser and device. It means that the sign-out completed. Two side steps fall outside that confirmation. One clears the record of browsers where the person chose to skip two-step verification. The other removes the push-notification registrations that Claude holds for the person's phones, desktop apps, and browsers. A 200 confirms neither step.